**Checking my understanding: the Linux live-streaming pattern in the Zoom plugin for Claude is meant for sending session media to an outside streaming destination, right?**

Yes. The video-sdk skill of the partner-built Zoom plugin (GitHub repository anthropics/knowledge-work-plugins) states the use case in its Live Streaming (Linux) example: "Use this pattern when you need to relay captured session media to an external live-streaming destination."

The pattern has three steps. You capture raw audio and video from the Zoom Video SDK session on Linux, you mux (combine the audio and video) or encode it as needed, and you push it to an RTMP or WebRTC destination. The deciding condition is where the captured media has to end up: the skill recommends this approach when the target is an external live-streaming destination.